Sentry is a software monitoring platform that takes in billions of events every day and gives development teams the context they need to debug issues in production. For each error, that context includes stack traces, profiling data, trace connections, logs, spans and metrics. Anthropic's customer case study about Sentry and Claude Managed Agents lists it as a medium-sized company in the software industry, located in North America.